**Which identifiers a filter expects**

Wen, an IT administrator at a publisher, wants Claude activity for the editorial group. His records hold the group's plain UUID, and one editor left the group at midday on the day in question.

On the Claude API's List User Activity endpoint (`GET /v1/organizations/analytics/users`, Claude Enterprise plan, `read:analytics` scope), each `filter[]` dimension has its own value form:

- `project_id` takes a tagged project id (`claude_proj_...`).
- `user_id` takes a tagged user id (`user_...`), as emitted in responses.
- `rbac_group_id` takes a tagged id (`rbac_group_...`, as emitted in responses and by the spend-limits API) or a bare group UUID.

Wen's UUID therefore works in `filter[]=rbac_group_id:{id}`. The departed editor still matches, because the group filter uses time-of-usage attribution: it includes users who held the group at any point during each covered UTC day.